Which certificates are safe to throw away? A city bike-share operator is retiring one place where its link between Claude and the dock-status service runs. It has two clusters, a stopped test deployment, and two Docker Compose hosts.

For a Claude Enterprise MCP tunnel, removal of an install (one copy of the tunnel stack) starts with an inventory. Print and record the certificate authority (CA) fingerprint of every install of the tunnel. Stopped installs count, and so do installs that share a cluster or host. On Helm, use each install's own name and cluster context. On Docker Compose, use its own deployment directory.

An added Docker Compose host uses the CA of its first host, the one set up first. For that added host, record each fingerprint of the first host whose certificate it uses. The list later decides which CAs must not be revoked.